`BatchCreateParams.Request.Params` describes one request inside a Message Batch in the Claude Java SDK, with builder methods such as `.model()`, `.maxTokens()`, `.addUserMessage()` and `.addTool()`. A Message Batch is a collection of Messages API requests processed asynchronously. Beta names do not belong on this inner class. When a batch needs a beta feature, `.addBeta(...)` is called on the outer `BatchCreateParams` builder, the one that holds the requests.

```java
BatchCreateParams.builder()
    .addBeta(betaName) // outer builder
    .addRequest(BatchCreateParams.Request.builder()
        .customId("request-1")
        .params(BatchCreateParams.Request.Params.builder() // no beta name here
            .model(model)
            .maxTokens(16000L)
            .addUserMessage("Summarize climate change impacts")
            .build())
        .build())
    .build();
```